**Q: Export request for Claude for Manufacturing, and we don't know who'll own the job yet. Leave that line empty?**

No. The `custom-connector` skill in Anthropic's Claude for Manufacturing plugin tells Claude that an export request at Tier 7, the scheduled export contract on its access ladder, must name an owner. The owner is named as a role, such as "your ERP administrator," even when the individual person is unknown. The reason is that scheduled exports stop running silently, and someone has to be reachable when that happens. A specification whose owner line is blank leaves no one to call when the folder that receives the exports stops getting newer files.